Developers who want Claude Sonnet 5.5 to start its reply immediately, with no thinking first, may reach for `"disabled"`, but that is the wrong thinking type for this model. The working option is limited to `low`, `medium` and `high` effort (the level of token spending), and it gives a 400 error at `xhigh` or `max`. It also rules out switching levels midway: a per-message `output_config.effort` that differs from the current level gets a 400 error. The Messages API setting is `thinking: {"type": "between_tools"}`.